**How to inspect the JWT-SVID that spiffe-helper writes for Idira SWA**

Workloads that reach the Claude API through Workload Identity Federation with Idira Secure Workload Access (SWA) present a JWT-SVID, a short-lived JWT holding their SPIFFE ID. When spiffe-helper keeps that token in a file, you can read its claims locally.

1. Open a shell where the workload runs. On Kubernetes, use `kubectl exec` in the application container. On a VM or bare-metal host, run as the workload's user.

2. Decode the file named by `ANTHROPIC_IDENTITY_TOKEN_FILE` with `jq`. Never paste the token into a web-based decoder, because it is a live credential.

```bash
jq -rR 'split(".")[1] | gsub("-";"+") | gsub("_";"/") | @base64d | fromjson
 | {iss, sub, aud, lifetime: (.exp - .iat)}' "$ANTHROPIC_IDENTITY_TOKEN_FILE"
```

3. Check each field against what the exchange requires:

| Field | Should be |
| --- | --- |
| `iss` | The issuer URL registered with Anthropic |
| `sub` | The SPIFFE ID that the federation rule matches |
| `aud` | An audience containing `https://api.anthropic.com` |
| `lifetime` | At most `3600` seconds, unless the issuer's maximum was raised |

4. Correct whatever differs. A wrong `aud` means the JWT-SVID must be requested with the Anthropic audience. If `iss` is the SWA trust domain's issuer URL but differs from the registered one, even by a trailing slash, set the federation issuer's `issuer_url` to the exact `iss` string. That is the remedy for the `jwt_issuer_mismatch` failure reason.